**Cleanup scripts and memory store directories**

A script that clears out or rewrites files inside a self-hosted Claude Managed Agents sandbox can break memory sync if it reaches into a store directory such as `/mnt/memory/user-preferences/`. Every such directory contains a marker file, and the SDK worker `EnvironmentWorker` declines to sync a directory once that marker has been deleted or modified. Any tooling that touches memory directories should therefore skip the file named `.anthropic-memory-store`.